**Q: I just got the "you've reached your limit" type of message in Claude mid-conversation, and there's a "Reset for free" button on it. I thought resets were only done through settings. Is this a different thing?**

It's the same button. For a limit reset, the offer occasionally given to eligible Claude plans to restore usage, "Reset for free" shows up in two places. One is the Limit resets section of Settings > Usage. The other is the message you see when you reach a limit. The settings page is the route when you want to use a reset before reaching any limit, and it shows the expiry date if the reset has one. Either way, using the reset can't be undone.